Kwame, a freelance developer maintaining Claude Managed Agents deployments for a travel agency, is building a status board. He wants one column for pauses where something could not be located, and he needs to know which error types belong in it.

In the Anthropic Terraform provider, a public beta, the `anthropic_beta_deployments` data source places a failed run's error under `items.paused_reason.error.error`. Five of the error types in that block share the ending `_not_found_error`:

```
environment_not_found_error
file_not_found_error
session_resource_not_found_error
skill_not_found_error
vault_not_found_error
```

Those five fill Kwame's column. Environments and vaults also appear in separate types, `environment_archived_error` and `vault_archived_error`, which he files elsewhere. All of these attributes are read-only, and `paused_reason` itself is non-null only when the deployment's `status` is `paused`.